**The thinking mode in which no Claude model accepts a forced tool call**

In one Claude API configuration, the forcing `tool_choice` types `any` and `tool` are unavailable whichever model you pick. The workaround there is prompting: set the type to `auto`, then state the conditions for using the tool, as in "Use the calculator tool for arithmetic." The restriction comes from the request's `thinking` parameter, and it applies whenever that parameter's type is `enabled`, the mode known as manual extended thinking:

```json
{ "thinking": { "type": "enabled", "budget_tokens": 10000 } }
```